Claude Sonnet 5.5 is the second model in Anthropic's Claude 5.5 family. Anthropic positions it as a complement to Claude Opus 5.5 that is faster and lower in cost. The announcement on Anthropic's Claude changelog also compares it with the earlier Sonnet 5, calling Sonnet 5.5 a clear upgrade over that model and listing its price at $2 / $10 per million tokens.